An 84% cut in permission prompts is the result Anthropic reported from internal use of one control on coding agents. The figure appears in "The path to an AI-native SDLC", which says limits on agents' reach should be set before their autonomy is increased, and notes that Anthropic's engineers work on remote virtual machines where only an approved list of destinations is reachable by agents. The control that produced the reduction restricts where shell commands can write and which sites they can reach; it is the Claude Code sandbox.